**Targeting particular commands or MCP tools with a Claude Code hook**

Sometimes a hook should fire for one kind of shell command rather than for every use of the Bash tool. Claude Code allows the arguments to be written into the pattern, so `"Bash(npm test*)"` narrows the trigger to commands beginning with npm test. Hooks aimed at Model Context Protocol (MCP) tools use a different shape:

```
mcp__memory__.*
```

Both forms are values for the hook's `matcher` field, which filters the tools that can set it off.